A freelance developer wants vulnerability scans on a client's repository through AWS. The client has handed him a key that stops working on a set date, and he asks whether he can use it instead of having the workflow assume a role.

He can. In a workflow for the Claude Security plugin's GitHub Action on Amazon Bedrock, a Bedrock API key with an expiry can replace the sign-in step, which is the `aws-actions/configure-aws-credentials@v4` step in the sample. He makes two changes:

- He stores the key as a secret and sets `AWS_BEARER_TOKEN_BEDROCK` in `env:` from that secret.
- He sets the action's `aws_region` input, spelled with an underscore, unlike the `aws-region` input of the removed step.

The action keeps `use_bedrock: "true"` and the two model lines, `default_sonnet_model: us.anthropic.claude-sonnet-5` and `default_opus_model: us.anthropic.claude-opus-4-8`.